**`provider: vertex`**

`provider: vertex` sends a self-hosted Claude Managed Agents server's model calls to Claude Models on Google Cloud (Google managed).

```yaml
inference:
  provider: vertex
  region: us-east5
  project_id: my-project
  #model_id_overrides:
  #  claude-haiku-4-5: claude-haiku-4-5@20251001
```

`region` is required. It holds either `global` or a location of Google Cloud's Agent Platform that offers the models you use. `project_id` names the project that calls are made in and billed to. Uncomment the optional `model_id_overrides` lines to map a Claude API ID to a different ID.